**`databricks-agent-bricks`**

`databricks-agent-bricks` is one of the skills included in the Databricks plugin for Claude. Its job is creating Agent Bricks, and its description names two kinds. The first is the Knowledge Assistant, abbreviated KA, which handles question answering over documents. The second is the Supervisor Agent, used for multi-agent orchestration, which the description marks with the abbreviation MAS.